Switching a Python script from the standard `Anthropic()` client to the Anthropic-operated API on Google Cloud leaves calls like `client.messages.create(...)` and `client.beta.sessions.*` in the same form, subject to the platform's feature limits. The install command and the constructor are what change in the code. Run `pip install -U "anthropic[google_cloud]"`, then build the client:

```python
from anthropic import AnthropicGoogleCloud
client = AnthropicGoogleCloud()
```

This class, `AnthropicGoogleCloud`, is in beta and connects to Claude Models on Google Cloud (Anthropic managed).